Each value in `git.allowed_push_refs` (`CMA_GIT__ALLOWED_PUSH_REFS`) is a branch reference under `refs/heads/` that agents on a self-hosted Claude Managed Agents server may push to. A trailing slash changes the meaning: `refs/heads/agent/` allows every branch under it, whereas `refs/heads/agent` allows that one branch. The setting has no default, and agents can't push without it. Whatever the list contains, the server always refuses a push that deletes a branch or that changes something other than a branch, such as a tag.